A volunteer grant writer for an animal rescue already does much of his work in Claude. When it is time to look for foundations that might fund the shelter, he would prefer to stay where he is working.

Kindora offers a way to do so. Kindora is a fundraising platform, co-founded by Justin Steele, that uses Claude to evaluate funder fit the way a program officer would and to narrow thousands of matches to the few worth pursuing. Its MCP connector links those capabilities to Claude: according to Anthropic's case study, the connector lets nonprofits access Kindora's prospecting tools directly within Claude. The grant writer would therefore reach the funder prospecting tools from inside Claude through the Kindora MCP Connector.